Tomás sells bicycle parts online and wants to collect product data from other shops. He has read that the Apify plugin for Claude advertises thousands of tools, and his worry is practical: how would he find a suitable one among so many, and learn about it before relying on it?

Apify's tools are called Actors, and the plugin includes four tools for finding Actors and getting their details:

```
search-actors
search-actors-widget
fetch-actor-details
fetch-actor-details-widget
```

They come in two pairs. The names `search-actors` and `search-actors-widget` cover the search for Actors, while `fetch-actor-details` and `fetch-actor-details-widget` cover getting an Actor's details. In each pair, the second name is the first with `-widget` added. All four appear under Tools on Apify's listing in the Claude marketplace, whose description names e-commerce among the sources that Actors can extract structured data from.